To approve every shell command yourself while the server evaluates the remaining built-in tool calls of a Claude Managed Agents agent, combine a toolset-wide policy with one exception. Set the agent toolset's `default_config` to `{"enabled": true, "permission_policy": {"type": "auto"}}`, then add this override to its `configs` array:

```json
{ "name": "bash", "permission_policy": { "type": "always_ask" } }
```

The per-tool policy takes the place of the default for `bash` alone, and tools such as `read` and `edit` remain on `auto`.